**How a message's history can make it unreadable**

When and how a message was sent affects whether the Safety Cases API can return it on Claude Models on Google Cloud (Anthropic managed) or Claude Platform on AWS. Messages that predate the workspace's use of its safety data bucket, or predate the arrival of flagged message reads on that platform, can stay unreadable, as can messages sent with a user profile. The symptom is a lasting 404. A message lacking a stored copy may produce that same 404, or a response with no content.